Waiting can be enough to clear a block on usage credits in Claude Code. If the request needed credits because a plan usage window ran out, access comes back when that window resets, and nobody has to raise the limit. The spend limit message states the time, for example `· your session limit resets 3:45pm`. For a list of all the plan's windows with their reset times, the command is `/usage`.